# The computer use toolset entry and its four parameters

The computer use tool in the Claude API gives Claude screenshot, mouse and keyboard control of a desktop that your application runs. In the `computer_toolset_20260801` version it is a toolset: one entry in the request's `tools` array that exposes 17 member tools, such as `screenshot`, `left_click` and `zoom`.

The entry takes four parameters. Only `type` is required, and its value is `computer_toolset_20260801`. The other three, `configs`, `cache_control` and `allowed_callers`, are optional. For this toolset the sole accepted value of `allowed_callers` is `["direct"]`.

Individual members are adjusted through `configs`, an object whose keys are member names. Each member has two settings. The `enabled` setting is `true` by default for every one of the 17 members, `zoom` among them. The `defer_loading` setting, which serves tool search, is `false` by default. A member that `configs` doesn't mention keeps both defaults, so the object lists only exceptions.

A prompt caching breakpoint at the toolset definition is set with `cache_control`, which belongs on the entry only. Breakpoints elsewhere follow a separate rule. Claude often issues several computer actions in one turn, called a batch, and a breakpoint on any `tool_use` or `tool_result` block within that batch takes effect at the end of the batch.

The following entry suits an environment that has no zoom implementation. It withholds the `zoom` member and caches at the toolset definition:

```json
{
  "type": "computer_toolset_20260801",
  "configs": {
    "zoom": { "enabled": false }
  },
  "cache_control": { "type": "ephemeral" }
}
```

The remaining 16 members stay enabled because they are absent from `configs`.